**Blocking Claude Code sessions until the developer signs in**

To stop Claude Code sessions on a gateway or cloud provider unless the developer has signed in to the organization, an administrator deploys the managed setting `enforceAnthropicSignIn` with the unquoted value `true`. Quotation marks around that value keep Claude Code from starting. The key also breaks Claude Desktop on a computer that runs it on the organization's provider, so it doesn't belong there: scheduled tasks and sessions in the Claude and Code tabs stop, because Claude Code rejects Desktop-started sessions whether or not the developer is signed in.